**Quick one: paste-ready config to see the model name and context % under the Claude Code prompt?**

Add this `statusLine` entry to a settings file such as `~/.claude/settings.json`:

```json
{
  "statusLine": {
    "type": "command",
    "command": "jq -r '\"[\\(.model.display_name)] \\(.context_window.used_percentage // 0)% context\"'",
    "padding": 2
  }
}
```

The command prints the model's display name in brackets, followed by the context usage percentage and the word "context". The `padding` value of `2` adds two characters of horizontal spacing. You need `jq` installed, and the command runs in a shell; PowerShell and Git Bash on Windows have their own equivalents. If `allowManagedHooksOnly` is on, or `disableAllHooks` is set outside managed settings, Claude Code runs only the managed status line and not this one.